Beckett is a plugin listed in the Claude marketplace at claude.com/marketplace/plugins/beckett. Its listing describes it first as "Notes that organize themselves," and then names the other kinds of personal information it holds: tasks and reminders, a calendar, grocery lists, recipes and meal plans, watchlists, birthdays, and habits. The plugin therefore covers note-keeping together with everyday planning in one place.